**Network egress restriction and prompt injection**

Network egress restriction limits where a self-hosted Claude Managed Agents (beta) sandbox can open outbound connections. It matters because of prompt injection: an agent that has been prompt-injected can send whatever it reads to any address within its sandbox's reach. With the `cma-sandboxes` Helm chart on Kubernetes and its default network policies, that reach covers the public IPv4 internet, minus private ranges, the cloud metadata server and the addresses in `egress.clusterCIDRs`.